**Position and form of kept turns**

Kept turns occupy the middle of the request that follows keep-tail compaction on the Claude API (beta header `compact-2026-09-04`), the pattern that summarizes older turns and preserves recent ones. The order is:

1. the compaction block that the API returned,
2. the kept turns,
3. the new `user` message.

The kept turns are sent exactly as they stand in the stored history. Any thinking blocks they contain are part of that history and are sent along with them.